Field technicians chat with a maintenance assistant that orders spare parts for them. Jobs often span several turns, and the screen is silent throughout. The Java developer assumes that showing live text means giving up the helper that executes tools and writing the loop by hand.

The tool runner in the Anthropic Java SDK, the helper that runs the tools Claude calls, can stream. `toolRunner.streaming()` yields one `StreamResponse` per turn and continues to run the tools, so each turn's events can be shown as they arrive.

Bad tool calls are handled in two different ways. A call that was cut off by `max_tokens`, the output token limit, is skipped. A call with invalid JSON is still run. For that reason the input check has to live inside the tool: the part-ordering function should confirm that it received a part number and quantity before it places an order.